`bootstrapHeaders` (static headers) and `bootstrapHeadersHelper` (an executable that prints headers as JSON) could authenticate the bootstrap configuration fetch on their own as of Claude Desktop v1.32885.1 (2026-08-18), in third-party (3P) deployments. When either was set and no `bootstrapOidc` provider was configured, the headers counted as sufficient authentication, so that fetch required no per-user sign-in. One precedence rule applied: a per-user sign-in bearer, when also present, still won on the `Authorization` header.